Sofia, a platform administrator, has two Python jobs that reach Claude through Google Cloud. One works only with organization-level administration, and the other sends messages to a model. She wants to know which job needs the `wrkspc_...` identifier her team was given.

That identifier is the workspace ID. When `AnthropicGoogleCloud` in the Anthropic Python SDK derives its URL, meaning no `base_url` override is given, `workspace_id` is required for every route outside `/v1/organizations`, `/v1/user_profiles` and `/v1/compliance`. Those three organization-level routes are sent to the project's organization endpoint and need none.

A job that stays within those routes can leave it out. Sofia's messaging job must supply it, either through `ANTHROPIC_GOOGLE_CLOUD_WORKSPACE_ID` or in code:

```python
from anthropic import AnthropicGoogleCloud

client = AnthropicGoogleCloud(
    project="your-gcp-project",
    location="us-central1",
    workspace_id="wrkspc_...",
)
```